**How does the Zoom plugin's Express.js webhook example let me monitor whether the server is healthy?**

The example in the partner-built Zoom plugin (`anthropics/knowledge-work-plugins`) adds a `GET /health` route to help keep the endpoint up through Zoom's periodic revalidation. The route calls `checkDependencies()`, a placeholder that returns `true` and is meant to check the database connection, external APIs and the like. A healthy server answers HTTP 200 with `status: 'ok'`, a timestamp and `process.uptime()`. An unhealthy one answers HTTP 503 with `status: 'unhealthy'` and a timestamp.

```javascript
app.get('/health', (req, res) => {
  // Check dependencies (database, external APIs, etc.)
  const isHealthy = checkDependencies();

  if (isHealthy) {
    res.status(200).json({
      status: 'ok',
      timestamp: new Date().toISOString(),
      uptime: process.uptime()
    });
  } else {
    res.status(503).json({
      status: 'unhealthy',
      timestamp: new Date().toISOString()
    });
  }
});

function checkDependencies() {
  // Check database connection, external APIs, etc.
  return true;
}
```